Three situations can hold back an estate brief: the household's identity isn't confirmed, an overlapping read is waiting to learn which system is the book of record, or two systems disagree about an account's present-day titling or beneficiary. These blocking questions are raised immediately, never after the file. An unreachable system is not among them. In that case the markdown file is still written with placeholder sentences and pending markers, and requests for the missing material follow in chat. Anthropic's Claude for Financial Advisors plugin sets this order in its estate-and-tax-brief skill.